**Q: Does Claude Mythos Preview get code execution everywhere the feature ships, including AWS?**

The two lists differ. The code execution tool, which lets Claude run Python and Bash in a sandboxed container, has stable status on four platforms:

- Claude API
- Claude Platform on AWS
- Claude Models on Google Cloud (Anthropic managed)
- Microsoft Foundry (hosted on Anthropic)

For Claude Mythos Preview (`claude-mythos-preview`), code execution is supported on two of them: the Claude API and Microsoft Foundry. Claude Platform on AWS is not named among the platforms supporting code execution for that model, so plan Claude Mythos Preview workloads that need the sandbox around the Claude API or Microsoft Foundry.